To answer Zoom's challenge to a webhook URL, the Zoom plugin's meeting dashboard example in `anthropics/knowledge-work-plugins` sends back JSON with two fields. `plainToken` echoes the token found in the request's `payload`, and `encryptedToken` is that token's HMAC-SHA256 hex digest, keyed with `ZOOM_WEBHOOK_SECRET`. This branch returns ahead of signature verification, which is done by the example's `verifyWebhook` function. It runs when the request's `event` is `endpoint.url_validation`.

```javascript
const hash = crypto
  .createHmac('sha256', process.env.ZOOM_WEBHOOK_SECRET)
  .update(req.body.payload.plainToken)
  .digest('hex');
return res.json({
  plainToken: req.body.payload.plainToken,
  encryptedToken: hash
});
```